Priya runs desktop IT for a regional accounting firm. She has spent a session with Claude deciding which features of the Claude Office add-in to switch off, and she wants to check the rules before any file is produced.

The access-policies command in the `claude-for-msft-365-install` plugin has that check built in. In its last step, "Validate and hand off", Claude is instructed to read the finished `access_policies` array, a JSON list of allow and deny statements, back to the admin as a table before generating anything. The table covers effect, action, resource and identifiers. For a rule that turns off response feedback for everyone, the row would read:

| effect | action | resource | identifiers |
|---|---|---|---|
| deny | `thumbs` | none | none |

After the read-back, Claude passes the array to the plugin's manifest command, `/claude-for-msft-365-install:manifest`, as the `access_policies` key.